**Read-only cURL recipes for Claude Enterprise members and group members**

These recipes call the Admin API for a Claude Enterprise (claude.ai) organization. Each request needs an Enterprise Admin API key whose scope fits the call. cURL passes that key in `x-api-key` and adds an `anthropic-version` header. In the commands, `ANTHROPIC_API_KEY` holds the key and `API_VERSION` holds the API version string that you use.

*Recipe 1: list everyone.* The same collection endpoint also finds a member by email address.

```bash
curl https://api.anthropic.com/v1/organizations/users \
  -H "x-api-key: $ANTHROPIC_API_KEY" \
  -H "anthropic-version: $API_VERSION"
```

*Recipe 2: read one member.*

```bash
curl https://api.anthropic.com/v1/organizations/users/user_01AbCdEfGhIjKlMnOpQrSt \
  -H "x-api-key: $ANTHROPIC_API_KEY" \
  -H "anthropic-version: $API_VERSION"
```

Check the method whenever you adapt recipe 2. On `/v1/organizations/users/{user_id}`, a `GET` only reads, a `POST` changes the person's role, and a `DELETE` takes them out of the organization.

*Recipe 3: see who is in a group.* Put the group's ID in `GROUP_ID`.

```bash
curl "https://api.anthropic.com/v1/organizations/rbac_groups/$GROUP_ID/members" \
  -H "x-api-key: $ANTHROPIC_API_KEY" \
  -H "anthropic-version: $API_VERSION"
```

The `members` path accepts writes as well. A `POST` to it adds someone to the group, and a `DELETE` with `/{user_id}` on the end drops one person from the group.

*Which key runs these?* A key carrying `read:org_audit`, a read-only scope, runs all three recipes, because it may call every user management `GET` endpoint: members, invites, groups, group members and custom roles. Two narrower scopes exist. `read:members` covers member and invite reads and is accepted by the custom-role endpoints, so it is enough for recipes 1 and 2. `read:rbac_groups` is the scope for group reads.